**Users define the schema, so there's no struct to deserialize into**

*My Rust tool assembles schemas at runtime and sends them to Claude. What type should the result be?*

Use `serde_json::Value`. In the Claude Rust SDK, the response to a structured outputs request (one whose reply follows your JSON schema) has a `parse_output()` method that yields the structured result. Annotate the variable as `Value` and you get generic JSON, which fits a schema with no matching Rust type:

```rust
use serde_json::Value;

let response = client.messages().create(params).await?;
let record: Value = response.parse_output()?;
println!("{record:#}");
```

`params` is a `MessageCreateParams` whose output config carries your schema. Both calls can be followed by `?`, so an error from either one is returned from a function such as `main` declared with `anthropic::Result<()>`.